**The mods API (`$`) in Claude Code**

The mods API is the set of methods that a Claude Code mod calls to act, and every hook receives it as its first argument, `$`. It is the mod's route to the file system, processes, and the network, and those calls run with the same permissions as the user running Claude Code. The hooks module has no network or file access of its own, no Node.js APIs, and no timer globals such as `setTimeout`. Standard JavaScript and web APIs remain available, including `URL`, `TextEncoder`, `AbortController`, and `crypto.subtle`.

```javascript
on('session.start', async ($, e, next) => {
  // $ is the mods API
  return next(e)
})
```